**If my Claude Enterprise traffic goes through Europe, my data lives in Europe too, right?**

A colleague mentioned that Anthropic routes some traffic to European countries, so I've been telling my team that our data is kept on EU servers. Can someone confirm?

**Answer:** That isn't correct, because routing location and storage location are different things. For commercial products such as Claude Enterprise and the Anthropic API, Anthropic may by default route traffic to select countries in Europe, Asia and Australia as well as the US, unless otherwise agreed or instructed by the customer. Customer data, however, is stored in the US. Traffic passing through a European country does not mean that the data is stored there.